# Worked example: answering `new_tab` in the browser use tool

An application runs the Claude API's browser use tool (`browser_toolset_20260801`) with one tab open. Claude calls the `new_tab` member, whose `input` is empty. The application opens a tab, makes it active, and replies:

```json
{
  "role": "user",
  "content": [
    {
      "type": "tool_result",
      "tool_use_id": "toolu_01WvHSbQVV9j5nWGvTmk4vNL",
      "toolset_name": "browser",
      "content": [
        {
          "type": "browser_state",
          "tabs": [
            { "tab_id": "tab-1", "title": "Documentation", "url": "https://example.com/docs" },
            { "tab_id": "tab-2", "title": "", "url": "about:blank", "active": true }
          ],
          "state_changes": [{ "type": "tab_opened", "tab_id": "tab-2" }]
        }
      ]
    }
  ]
}
```

The `content` holds a single `browser_state` block, the structured report of open tabs, with no text and no image. A successful result has this shape for all four tab members: `new_tab`, `switch_tab`, `close_tab`, and `list_tabs`. The API writes the wording that Claude receives.

`state_changes` records the call's side effects. A `new_tab` result needs exactly one `tab_opened` entry, and its `tab_id` must match the tab marked `active: true` in the full inventory. The URL is the one that the tab was opened at, here `about:blank`, even if the tab later redirects. Later results carry the URL that is current at that time.

From the active entry, the API renders `Created new tab with tab_id: tab-2, URL: about:blank. It is now the current tab.` If Claude next calls `switch_tab` with `tab-1`, the text is `Switched to tab tab-1`, taken from the call's `input.tab_id`. Closing `tab-2` yields `Closed tab tab-2` in the same way.

Had the tab failed to open, the reply would be reversed: ordinary error text, `is_error: true`, and no `browser_state` block.